A newly hired marketing operations specialist at a beverage company has a stack of housekeeping: bundle related drinks together for reporting, set up automated notifications to another system, bring a colleague onto the team, and cut off one shared feed of purchases.

Subtotal: For Brands is not limited to answering questions about the verified purchases that consumers share through Subtotal. From Claude, it also lets her manage product groups, Link tokens, webhooks, flows and team invites, and disconnect a connection. The tool list includes matching names such as `create_product_group`, `create_link_token`, `create_webhook`, `create_flow`, `invite_team_member` and `disconnect_connection`. These tasks alter the account rather than just read it. According to the plugin's listing, tools that change the account are marked as write actions, and tools that remove or overwrite something are marked as destructive.